Someone who wants to see a company's payables, receivables and spend from within Claude can connect BILL, which the listing says gives "instant visibility" into those three areas. The integration is found in the Claude marketplace under the name BILL, at the address claude.com/marketplace/plugins/bill, and its tagline there reads "Finance answers, where you are".